A screenplay-coverage service pins model IDs in a config file and will soon let production companies pay for their own Claude usage. Before switching, the developer wants a list to check the file against.

The feature is Linked billing, in beta on the Claude API, where customers pay through their own Claude organization. It works with these models:

```
Opus:   claude-opus-5-6, claude-opus-5-5, claude-opus-5,
        claude-opus-4-8, claude-opus-4-7, claude-opus-4-6,
        claude-opus-4-5-20251101
Sonnet: claude-sonnet-5-6, claude-sonnet-5-5, claude-sonnet-5,
        claude-sonnet-4-6
Haiku:  claude-haiku-5-5, claude-haiku-4-5-20251001
Fable:  claude-fable-5-2, claude-fable-5-1, claude-fable-5
Mythos: claude-mythos-5-2, claude-mythos-5-1, claude-mythos-5,
        claude-mythos-preview
```

The service's file names `claude-sonnet-4-6` for loglines and `claude-fable-5-1` for full reports. Both IDs appear on the list, so neither entry has to change. Two supported IDs carry a date suffix, `claude-opus-4-5-20251101` and `claude-haiku-4-5-20251001`, and the developer's check compares them in that full form.